**"What to tinker with" and its subheadings**

"What to tinker with" is one of the main headings in the agent README template of anthropics/agent-sdk-workshop, the outline used to document a workshop agent. It is divided into three subsections, which appear in this order:

```markdown
## What to tinker with

### Component selection

### The system prompt

### Good test prompts
```

Each subsection holds a bulleted list that the author adapts to the agent being described.